After a month of prototyping a rehearsal planner for amateur choirs, a developer has run hundreds of throwaway agent conversations and assumes that each one vanished when her script exited. In Claude Managed Agents (beta), sessions are stateful resources, and their transcripts persist until you delete them. Ending the script or closing a stream is not a deletion, so tidying up the test runs is a step she has to take herself.

The feature's retention status reflects this. The session event stream is not eligible for Zero Data Retention (ZDR), with one exception: self-hosted Managed Agents under Legacy ZDR. Outside that case, she should plan on every rehearsal-planning transcript being kept until she deletes it.